**Question first or PDF first? And which page numbers?**

*I always put my question at the top of the message and attach the PDF after it. I'm also unsure how to point Claude at a given page. Does either matter?*

Both are covered by the best practices for PDFs in the Claude Messages API. Reverse your order so the `document` block comes before the text, and refer to pages by their logical page numbers, meaning the ones your PDF viewer shows. In Python, with `file_upload` returned by a Files API upload, the user message's content looks like this:

```python
content = [
    {
        "type": "document",
        "source": {"type": "file", "file_id": file_upload.id},
    },
    {"type": "text", "text": "Summarize the chart on page 4."},
]
```